# The path of a call through the browser toolset

Between Claude writing a tool call and reading its result, the beta browser toolset in Anthropic's Python and TypeScript SDKs follows a fixed sequence. Take a turn in which Claude writes three calls: `switch_tab`, `navigate` and `get_page_text`.

The first stage is ordering. A toolset, browser or computer, executes one call at a time, following the order in which Claude wrote them. The `navigate` therefore waits for `switch_tab` to finish.

Next come the checks. Your URL policy, file policy and `confirm` callable are consulted before a call runs. Early start, the tool runner option `run_tools_eagerly` (TypeScript: `runToolsEagerly`) that lets calls begin during streaming, keeps this stage intact. What it can alter is the moment: `confirm` may be invoked before Claude's response has finished streaming.

A call that passes reaches the driver, your class that operates the browser. If the member takes a `tab_id`, the driver is obliged to act on the tab with that ID.

The SDK then assembles the result. On success, it ends with a `browser_state` block derived from the driver's state report. For `switch_tab`, this block is the entire result, as it is for `new_tab`, `list_tabs` and `close_tab`.

Now suppose `navigate` fails. Claude receives an error result, and no `browser_state` block is attached to it. The failure also ends the toolset's work for this turn, so `get_page_text` doesn't run. Early start makes no difference to either rule of sequencing: calls remain serial, and a failed call still stops the ones that the same toolset had later in the turn.